Reading overnight logs, Lucia, a junior site reliability engineer, finds `could not connect to Postgres at boot, attempt 1 of 3` from the server that signs her colleagues in to Claude Code. She wonders whether to open an incident.

Claude apps gateway logs this line when the database wasn't reachable yet, for example on a cold instance whose network is still coming up. That reading holds when the reason is anything other than `remaining connection slots are reserved`, which points to the database running out of connections. If the gateway then finishes booting, Lucia has nothing to do.

If it exits with `could not connect to Postgres`, she checks `store.postgres_url`, including that it names one host, and the network path to the database. When attempts time out rather than being refused, raising `store.connect_timeout_seconds` gives each attempt longer.